Claude for Financial Advisors, from Anthropic, has Claude draft three kinds of work for an advisor: follow-ups, updates to the CRM (the firm's customer relationship management system) and compliance checks. These come as drafts, which the advisor reviews and approves. Anthropic's on-demand webinar "Inside Claude for Financial Advisors" lists how the drafting works among the things that viewers will learn.